Hiroshi is preparing a warehouse inventory viewer that runs inside Claude with its own OAuth sign-in. He has been pasting his server address into a checksum tool and counting characters by hand, and he keeps miscounting.

One shell command produces the value he needs. His viewer is an MCP App, and the value is `_meta.ui.domain`, which lets conversations share one sandbox origin. He runs this with his own connector URL in place of the example:

```shell
node -e 'const yourServerUrl = "https://example.com/mcp"; console.log(require("crypto").createHash("sha256").update(yourServerUrl).digest("hex").slice(0,32) + ".claudemcpcontent.com")'
```

The command takes the SHA-256 digest of the URL, keeps the first 32 hexadecimal characters, and appends `.claudemcpcontent.com`. The URL must be exactly the one configured for the connector in Claude, including scheme, path, and any trailing slash. A local stdio connector has no URL to hash and can't use the field.